**A floor of 100 that lives in two places**

An integer field that must be 100 or higher is handled in two places by most SDK helpers for Claude structured outputs (responses shaped by a JSON schema). On Claude's side, the keyword is gone: the field is an ordinary integer whose description includes `{minimum: 100}`. On the application's side, a helper that validates responses tests the returned value against the rule as first written, `minimum: 100`. A helper without response validation skips that second part. The split results from SDK transformation, which the Java SDK doesn't do; it rejects unsupported constraints.